How many output tokens did a streamed Claude response use? In the Claude API Rust SDK, the count is in `message.usage.output_tokens` on the complete message. That message comes from `stream.final_message().await?`, provided the stream was opened with `client.messages().create_stream(params).accumulate().await?` so that it assembles the message. After the loop over the stream's events ends, these two lines fetch the message and print the count.

```rust
let message = stream.final_message().await?;
println!("\n{} output tokens", message.usage.output_tokens);
```